Some applications that display Claude's todo progress need to send further messages while the agent is still running. The Agent SDK's todo-tracking examples, in both Python and TypeScript, aren't written that way: each passes one prompt to `query()` as a single-shot call and watches the stream for `TaskCreate` and `TaskUpdate` tool calls. Todo tracking isn't tied to that form. The Agent SDK feature to use in place of single-shot calls, for delivering messages to a running agent, is streaming input.